**Telling Claude about yourself once**

A person who wants all of their Claude conversations to reflect who they are, which assumptions to make and what manner of speaking they prefer does not need to repeat that in each chat. Writing it down a single time as a brief note makes it apply across every conversation. The note lives in Settings under the name Instructions for Claude.